# Decision guide: an MCP server needs an LLM completion

A Model Context Protocol (MCP) server that needs a language model can ask the connected client for a completion through Sampling, or it can call an LLM provider's API itself. SEP-2577 (created 2026-04-14, Final status) deprecated Sampling, and that shapes the choice.

**Are you building a new server?** Integrate directly with an LLM provider API. SEP-2577 names this as the alternative to Sampling, and it gives the server full control over model selection, parameters and streaming.

**Are you counting on clients to supply completions?** SEP-2577 reported that few clients support Sampling, even though it has been available since the November 2024 specification.

**Are you a client author deciding whether to add Sampling?** Weigh the cost first. A correct implementation needs human-in-the-loop approval, model selection logic and attention to security considerations, and since SEP-1577 it also needs tool loop support. SEP-2577 says that this complexity contributed to low client adoption.

**Does your server already use Sampling?** Identify what the deprecation covers in your code: the `sampling/createMessage` request and the `ClientCapabilities.tasks.requests.sampling` capability. Then plan a migration to direct provider calls.

**How much time is there?** Sampling stays fully functional in specification versions released within one year of the version that deprecates it. Each of those versions supports the feature for a further year after its own release, which extends the migration window before full removal. That extension rests on an assumption: the one-year-per-version support policy, which was proposed in a separate SEP.